A field researcher named Anouk uses Claude Code over a slow, uneven connection at a remote station. Responses sometimes pause for a long stretch partway through, and she wants control over how much silence Claude Code tolerates on a streamed response.

Claude Code has a streaming idle watchdog, which watches for a response stream that has gone quiet for longer than a threshold. Version 2.1.84 (March 26, 2026) added the `CLAUDE_STREAM_IDLE_TIMEOUT_MS` environment variable to configure that threshold, with a default of 90 seconds. If Anouk leaves the variable unset, the 90-second default applies. To change it, she sets `CLAUDE_STREAM_IDLE_TIMEOUT_MS` in the environment that Claude Code runs in, choosing a longer threshold for her link. Someone who wants stalled streams noticed sooner would choose a shorter one.